Zoom's texteditor sample app, found at github.com/zoom/zoomapps-texteditor-vuejs, uses public Y.js signaling servers. A signaling server is the URL passed in the `signaling` option of `WebrtcProvider` when a Zoom App syncs state with Y.js. The Zoom plugin's Collaborate mode guide notes the sample's reliance on public servers and warns that a production app should host its own signaling server.